**The proxy check in `egress-check.sh`**

The last test in `egress-check.sh`, the egress check script for self-hosted Claude Code runners, confirms that the self-hosted Agent Proxy (public beta) answers with a trusted certificate. It runs `openssl s_client` against `PROXY_HOST:PROXY_PORT` with `-verify_return_error`, choosing `-verify_hostname` when `PROXY_HOST` is a host name and `-verify_ip` when it is an IP address:

```bash
case "$PROXY_HOST" in *[!0-9.]*) verify=-verify_hostname ;; *) verify=-verify_ip ;; esac
if timeout 10 openssl s_client -connect "$PROXY_HOST:$PROXY_PORT" "$verify" "$PROXY_HOST" \
  -verify_return_error -brief </dev/null >/dev/null 2>&1
then result PASS 'proxy answers with a trusted certificate'; else result FAIL 'proxy check failed'; fi
```